Trying to get a prototype running fast, a data engineer named Sofia drafts the loosest identity rule she can for the Claude API. She sets only an audience, and considers adding `*` as the subject prefix to let everything through.

Neither shortcut is enough. The `FederationRuleMatch` object, which decides whether an incoming JWT (the token a workload presents) qualifies under a federation rule, has a minimum. It must include at least one of three fields: `subject_prefix`, `claims` or `condition`. A `subject_prefix` counts only when it is something other than a wildcard-only value like `*`, and `audience` alone is not sufficient.

Sofia can keep `audience`, but she has to add a non-wildcard `subject_prefix`, a `claims` match or a `condition`. Since all populated fields must pass, a JWT would then have to satisfy both `audience` and the field she adds.